When a Claude API application offers several tools, a tool request from Claude carries a name and an input, and the application must pick the right function to run. Comparing the name against each known tool in turn handles this, with `**tool_input` turning the provided input into keyword arguments. In Python, for three reminder tools:

```python
def run_tool(tool_name, tool_input):
    if tool_name == "get_current_datetime":
        return get_current_datetime(**tool_input)
    elif tool_name == "add_duration_to_datetime":
        return add_duration_to_datetime(**tool_input)
    elif tool_name == "set_reminder":
        return set_reminder(**tool_input)
```

Whichever branch matches returns its function's result. A function of this kind is a tool router, named `run_tool` in the Claude Academy course "Building with the Claude API".